Before launch, Hye-jin, a backend developer at a scheduling startup, faces two questions about her Zoom integration. Should it ask users for every permission in case a feature needs one later? And how will she find out afterward why a request was refused?

The authorization-patterns reference in the partner-built Zoom plugin, kept in Anthropic's knowledge-work-plugins repository, answers both among its best practices. It advises the principle of least privilege: request only the scopes the integration needs, scopes being the permissions granted to an OAuth token. A feature that only reads meeting details would ask for `meeting:read` and leave out `recording:read`. It also advises audit logging, which it defines as logging all authorization decisions, so the log covers allowed requests and refused ones alike. Both practices apply to Hye-jin's own backend code and do not describe Zoom's internal authorization mechanisms.